During an outage of the token service, Rafael's help desk got mixed reports: some developers kept working in Claude Code, while others who had just started a session were rejected by the gateway for a missing header.

The split matches how Claude Code handles a failing `customHeadersHelper` command, the script that generates HTTP headers in v2.1.341 or later. The outcome depends on why the command ran.

If it was a routine rerun, after five minutes or the interval set with `CLAUDE_CODE_CUSTOM_HEADERS_HELPER_TTL_MS`, requests keep using the previous headers. If it was the first run, or a rerun triggered by an expiring JSON Web Token (JWT), a `401` or a `403`, requests are sent without the command's headers.

In that second group, `/status` shows the error, so Rafael can ask affected developers to run it and report what appears.